A chief information officer at a federal agency is drafting a modernization plan and wants to state what the agency could do with Claude now that it has government authorizations. Anthropic's April 2, 2025 announcement that Claude was authorized for FedRAMP High and DoD Impact Level 2 (IL2) workloads on Google Cloud's Vertex AI lists two uses that fit. Anthropic said federal agencies could build AI applications and workflows while maintaining compliance with stringent security standards, and could support digital transformation initiatives with frontier AI capabilities. FedRAMP, the Federal Risk and Authorization Management Program, standardizes security assessment for federal cloud services; IL2 is a Department of Defense level. In the plan, these points should be attributed to Anthropic as the company's own description.